Priya maintains a small math helper for an AI tutoring app. Her argument definitions were written years ago for an older JSON Schema draft, and she wants to know which rules a client will apply if she pastes them in unchanged.

In the Model Context Protocol (MCP) specification, version 2026-07-28, each tool describes its arguments in `inputSchema`. When that schema has no `$schema` field, it uses the default dialect, JSON Schema 2020-12:

```json
{
  "name": "calculate_sum",
  "description": "Add two numbers",
  "inputSchema": {
    "type": "object",
    "properties": {
      "a": { "type": "number" },
      "b": { "type": "number" }
    },
    "required": ["a", "b"]
  }
}
```

Priya's definitions target draft-07, so she names that dialect explicitly. The `$schema` line goes inside `inputSchema`, next to `type` and `properties`:

```json
{
  "name": "calculate_sum",
  "description": "Add two numbers",
  "inputSchema": {
    "$schema": "http://json-schema.org/draft-07/schema#",
    "type": "object",
    "properties": {
      "a": { "type": "number" },
      "b": { "type": "number" }
    },
    "required": ["a", "b"]
  }
}
```